To keep prompts short, Daniel built his travel agency's Claude assistant to fetch only the single best-matching passage. It then failed on a question that needed the cancellation terms from one page and the refund timeline from another. In retrieval augmented generation (RAG), where Claude answers from retrieved chunks of documents, the retrieval step has to be able to load more than one chunk at a time.

The Claude Cookbook RAG guide (published July 2, 2024) tests for this. It describes its 100-sample evaluation dataset as relatively challenging, because some questions can be answered correctly only by synthesizing across several chunks. Its basic Python pipeline asks the in-memory vector database `db` for up to three:

```python
results = db.search(query, k=3)
```

Daniel raises his own limit from one chunk to three and joins their text into a single context string for Claude.